A genomics lab's pipeline assistant gives Claude two abilities, running shell commands and delegating to helper agents, and needs routing code plus a reply format. Anthropic's orchestration mode example (Claude API, Python SDK) matches on each `tool_use` block's name, after a guard that skips execution when the response stopped at `max_tokens`.

```python
match block.name:
    case _ if response.stop_reason == "max_tokens":
        output, is_error = "cut off at max_tokens, so not run", True
    case "Workflow":
        output, is_error = run_workflow(self.model, block.input.get("subtasks", []))
    case "bash":
        output, is_error = handle_bash_block(block)
    case _:
        output, is_error = f"unknown tool: {block.name}", True
tool_results.append(
    {"type": "tool_result", "tool_use_id": block.id,
     "content": output, "is_error": is_error}
)
# after the last block:
self.messages.append({"role": "user", "content": tool_results})
```

`run_workflow` launches parallel subagents and verifies their results. An unrecognized name yields an error result. All results return together in one user message. `handle_bash_block` runs model-written commands directly on the machine with no sandbox, so sandboxing is needed for anything beyond local experimentation.